A school's timetable service, built in Java, receives room booking requests from teachers as loose sentences. The developer wants `Booking` objects and is tired of splitting strings.

Structured outputs make Claude's response follow a schema, and the Claude Java SDK can take a class for it. Calling `.outputConfig(Booking.class)` on `MessageCreateParams.builder()` makes the SDK derive a JSON schema from the class and validate that schema. The types change from there: the builder produces a `StructuredMessageCreateParams<T>`, and `client.messages().create(params)` returns a `StructuredMessage<T>`, so variables need those declarations.

```java
static class Booking {
    public String teacher;
    public String room;
}

void main() throws Exception {
    AnthropicClient client = AnthropicOkHttpClient.fromEnv();

    StructuredMessageCreateParams<Booking> params = MessageCreateParams.builder()
        .model(Model.CLAUDE_OPUS_5_6)
        .maxTokens(1024)
        .addUserMessage("Mr. Okafor needs the chemistry lab.")
        .outputConfig(Booking.class)
        .build();

    StructuredMessage<Booking> response = client.messages().create(params);
}
```

The schema class should be top-level or `static` nested, and the SDK's local validation rejects constraints that the API does not support.